`mcp_tool_result` has four fields: `type`, `tool_use_id`, `is_error` and `content`. In the MCP connector (beta) of the Claude Messages API, this block carries what a Model Context Protocol (MCP) tool returned, and with the `mcp-client-2026-11-21` header its `content` can combine text and images. An image's `source` gives the type `base64`, a `media_type` and the encoded `data`.

```json
{
  "type": "mcp_tool_result",
  "tool_use_id": "mcptoolu_014Q35RayjACSWkSj4X2yov1",
  "is_error": false,
  "content": [
    { "type": "text", "text": "Revenue by quarter" },
    {
      "type": "image",
      "source": {
        "type": "base64",
        "media_type": "image/png",
        "data": "iVBORw0KGgoAAAANSUhEUgAA..."
      }
    }
  ]
}
```